**We run Claude Platform on AWS. I assumed the `request-id` header was the one to search for in CloudTrail. Is that right?**

No, that's the wrong one of the two. On Claude Platform on AWS, a response carries a pair of request IDs, and each has its own job:

- `x-amzn-requestid` is the AWS request ID. It is the primary ID, it is indexed in CloudTrail, and it is the value to use for CloudTrail lookups.
- `request-id` is the Anthropic request ID. It is the secondary ID, and it belongs in support tickets that you file with Anthropic.

To get the AWS value in code, read the `x-amzn-requestid` header through the SDK's raw-response accessor, which exposes response headers. In the Python SDK, that accessor is `with_raw_response`.